`mcp_servers` is a Claude API parameter that lets Claude connect directly to remote Model Context Protocol (MCP) servers. It fits when the servers are accessible by URL and the application needs only tool support. The alternative in the Anthropic TypeScript SDK is the set of MCP helpers in `@anthropic-ai/sdk/helpers/beta/mcp`, which convert MCP types to Claude API types. Those beta helpers suit local MCP servers, prompts, resources, and cases that call for more control over the MCP connection.